**How do I limit which plugin marketplaces my team can use in Claude Code? And is it checked only when they first add one?**

Use `strictKnownMarketplaces`. It is an allowlist that restricts which plugin marketplace sources users in your organization can add and install plugins from. The key is managed-only, so it goes in the settings your organization deploys, and its value is an array of marketplace source objects:

```json
{
  "strictKnownMarketplaces": [
    { "source": "github", "repo": "acme-corp/approved-plugins" }
  ]
}
```

The check is not limited to the first add. Claude Code enforces the allowlist on marketplace add and also on plugin install, update, refresh, and auto-update.